**`brand-guidelines` skill**

`brand-guidelines` is the second example skill in Anthropic's November 19, 2025 article "How to create Skills." Skills are custom instructions that extend Claude's capabilities, and a skill's description determines when it activates. This one's description reads: "Applies Anthropic's official brand colors and typography to any sort of artifact that may benefit from having Anthropic's look-and-feel. Use it when brand colors or style guidelines, visual formatting, or company design standards apply."